**Q: We renamed an IAM user who had created a Bedrock memory store via Anthropic's Terraform provider. My belief is that the ID recorded as creator still matches that user even though the ARN may not. True?**

That's right. In `anthropic_beta_bedrock_memory_store`, the read-only `created_by.iam_user_actor` describes an IAM user who created the store, using two fields. `arn` is the IAM user's ARN at the time of the request, and `iam_user_id` is the user's unique ID.

Renaming an IAM user changes its ARN but not its ID. The recorded `arn` reflects the moment of the request, so it can differ from the renamed user's current ARN, while `iam_user_id` still identifies the same user.